Priya runs a small catering business. A venue has emailed her its slide file, and she wants Claude to pull the pricing text out of it so she can write a reply. She isn't building any slides herself, so she wonders whether presentation tooling applies.

It does. A skill is a folder of instructions, scripts and resources that Claude loads for specialized tasks. The `pptx` skill in Anthropic's GitHub repository anthropics/skills (`skills/pptx/SKILL.md`) covers any task where a `.pptx` or `.potx` file is input, output or both. That includes creating decks, extracting text, editing, combining or splitting slide files, and working with templates, layouts, speaker notes or comments. Its description says to trigger whenever the user mentions "deck," "slides," "presentation," or a `.pptx` or `.potx` filename, regardless of what happens to the content afterward. Extraction for an email qualifies.